Jonas is an admin setting up Claude Tag for a company whose Pylon account lives on Pylon's EU host. He remembers hearing that the ready-made Pylon option was no use for that host, and he is about to tell his team that the connection must wait.

He should look again. With the Claude Code 2.1.277 release (September 18, 2026), the Pylon credential preset in Claude Tag access bundles was changed so that admins can point it at Pylon's EU host. A credential preset is a prepared entry for a particular service within an access bundle.

Jonas opens the access bundle in Claude Tag admin settings, chooses the Pylon preset, and points it at the EU host. The change was reported as an admin ability, so teammates without that role should pass the request to him.